**`BetaThinkingConfigParam`**

`BetaThinkingConfigParam` is the type of the `thinking` parameter in the Claude beta Messages API, and it configures Claude's thinking. It is a union of four variants:

```
BetaThinkingConfigParam = BetaThinkingConfigEnabled
  or BetaThinkingConfigDisabled
  or BetaThinkingConfigBetweenTools
  or BetaThinkingConfigAdaptive
```

The variants are enabled, disabled, between-tools and adaptive. The model named in the request determines which `type` values are accepted, and it also determines what happens when a request leaves `thinking` out entirely.